**Q: When Claude asks multiple-choice questions while building a plugin with create-cowork-plugin, why is there no "Other" choice? Is that an oversight?**

It is deliberate. Anthropic's create-cowork-plugin skill, which guides users through building a Claude Cowork plugin from scratch, instructs Claude to put its questions through AskUserQuestion. According to the skill, AskUserQuestion always includes a Skip button and a free-text input box for custom answers. For that reason the skill says not to include `None` or `Other` as options. The same passage gives Claude one more instruction about questioning users: it should not assume that "industry standard" defaults are correct.